Separating tenants' Claude Files API files by workspace works differently depending on the cloud. Two workspaces in the same project on Claude Models on Google Cloud (Anthropic managed) place no limit on who reads, uses, or manages their resources, because an IAM role covers all of them. Claude Platform on AWS allows granting or denying a specific workspace by naming it in an IAM policy. In both cases the cloud provider's IAM governs access.